**Q: I'm writing the models endpoint for our in-house gateway. What JSON should it return so Claude Code can list them?**

Have `/v1/models` return an object with a `data` array. For model discovery, which adds an Anthropic Messages format gateway's models to the `/model` picker, Claude Code reads three fields from each entry: `id`, plus `display_name` and `description`, both optional.

```json
{
  "data": [
    {
      "id": "claude-sonnet-4-6",
      "display_name": "Claude Sonnet 4.6",
      "description": "Default model for everyday coding tasks"
    },
    { "id": "claude-opus-4-8" }
  ]
}
```

The second entry shows the minimum, an `id` alone. Only IDs containing `claude` or `anthropic` are kept, and developers must enable discovery with `CLAUDE_CODE_ENABLE_GATEWAY_MODEL_DISCOVERY=1`.